`hooks/hooks.json` is the file where Phase 5 of `/plugin-dev:create-plugin` has Claude put a Claude Code plugin's hook configuration, hooks being the plugin's event-driven automation. The plugin-dev command tells Claude to prefer prompt-based hooks for complex logic and to use `${CLAUDE_PLUGIN_ROOT}` for portability. Any hook scripts that are needed belong in `examples/`, not in `scripts/`. Testing is done with two utilities, `validate-hook-schema.sh` and `test-hook.sh`.